**I wrote a test asserting that web fetch returns `unsupported_content_type` for anything exotic. A reviewer flagged it as fragile. Is she right?**

She is. Claude's web fetch tool supports text, HTML, and PDF, and `unsupported_content_type` signals a content type that isn't supported. The supported set can expand without notice, though, so a format rejected today might be accepted later. Don't build a test or a safeguard that depends on this error to block other types. A fetch can already return content outside those three formats, such as a ZIP file, and such content may produce `content_too_large` when it doesn't fit in the context window. Handle `unsupported_content_type` when it appears, but treat it as a report on one fetch, not as a filter.